**Q: We archived a few project tag keys, and now they're gone from the list our script pulls. Can I still see them through the API?**

Yes. The List Project Tag Keys endpoint of the Claude Admin API leaves archived tag keys out by default, because its optional boolean query parameter `include_archived` defaults to `false`. Set it to `true` to include them:

```
GET /v1/organizations/apps/project_tag_keys?include_archived=true
```

In the results, an archived key has a datetime in `archived_at`, while an active key has `null` there. If your script pages through results, keep the same `include_archived` value on each follow-up request that passes a `page` cursor, or the request returns `400`. This endpoint belongs to the Admin API for project tags, in beta for eligible Claude Enterprise organizations.